**I turned on `assume_role` with `session_name: email` in Claude apps gateway. What identity does AWS see now, and why doesn't my cost report list people?**

On a Bedrock upstream configured that way (gateway running Claude Code v2.1.281 or later), the gateway assumes the role once per developer per hour and uses the developer's email as the session name. That person's requests arrive at AWS as:

```
arn:aws:sts::<account>:assumed-role/<role>/<email>
```

Distinct principals are only half of it. To view spend for each one, you need an AWS billing export that contains IAM principal data. AWS calls the feature IAM principal cost allocation, and its page on that feature explains how to enable it and which billing tools display the data.